**Q: AI-written messages in the MCP Discord: OK if labeled?**

No. The Model Context Protocol (MCP) contributor Discord server has zero tolerance for AI-generated messages, and a label or disclosure does not make one allowed. The project values that server as a home for some of its most productive human-to-human discussions and keeps AI-generated text out of it for that reason. Posting an AI-generated message there is among the prohibited uses in the MCP AI Contribution Policy, and it can lead to a ban from the `modelcontextprotocol` organization and its community spaces, possibly a permanent one. Write your Discord messages yourself.